**Dropping the type argument from Managed Agents constructor calls in Go**

Since a required one-value `Type` field is a constant in Claude Go SDK v2 (API version `2026-10-21`), callers stop passing it to five beta union constructors. Delete the `type_` argument when you build a tool confirmation with `BetaManagedAgentsEventParamsOfUserToolConfirmation`, or a define-outcome event with `BetaManagedAgentsEventParamsOfUserDefineOutcome` or `BetaManagedAgentsDeploymentInitialEventParamsOfUserDefineOutcome`. Do the same for multiagent roster entries built with `BetaManagedAgentsMultiagentRosterEntryParamsOfBetaManagedAgentsAgents` and `BetaManagedAgentsMultiagentRosterEntryParamsOfBetaManagedAgentsAdvisors`. The newest Go release spells that pair `BetaManagedAgentsMultiagentRosterEntryParamsOfBetaManagedAgentsAgent` and `BetaManagedAgentsMultiagentRosterEntryParamsOfBetaManagedAgentsAdvisor`.